Can the user answer without scrolling? That check decides whether a batch of setup questions is too big for one turn. The numeric limit behind it is 2-3 answerable prompts, counted by subpart, which means a single question carrying 5 subparts is treated as 5 questions. Structured tap-through questions are favored where possible because they avoid both typing and scrolling. This pacing rule is set for Claude by the cold-start-interview skill, the setup interview of the privacy-legal plugin in the GitHub repository anthropics/claude-for-legal.